# Chat, Video and Scheduled Callback Compared: Zoom Contact Center on Android

The partner-built Zoom plugin in anthropics/knowledge-work-plugins shows three Kotlin patterns for starting a Zoom Contact Center service on Android. All three obtain a service from `ZoomCCInterface`, initialize it with a configuration value called `ZoomCCItem`, and end with `service.fetchUI()`. They differ in the details between those points.

| Aspect | Chat | Video | Scheduled callback |
|---|---|---|---|
| Getter | `getZoomCCChatService()` | `getZoomCCVideoService()` | `getZoomCCScheduledCallbackService()` |
| Identifier | `entryId = chatEntryId` | `entryId = videoEntryId` | `apiKey = callbackApiKey` |
| `sdkType` | `ZoomCCIInterfaceType.CHAT` | `ZoomCCIInterfaceType.VIDEO` | `ZoomCCIInterfaceType.SCHEDULED_CALLBACK` |
| Listener | `ZoomCCChatListener` | `ZoomCCVideoListener` | none |
| Calls `login()` | yes | no | no |

Chat is the only one of the three examples that logs in. After getting the service and calling `init` with its entry ID, the chat type and `CCServerType.CCServerWWW`, it adds its listener, calls `service.login()` and only then calls `service.fetchUI()`.

Video uses the same identifier parameter, `entryId`, but its middle steps are different. It sets video options on the service after `init`, adds a `ZoomCCVideoListener` and moves straight to `fetchUI()` without a `login()` call.

Scheduled callback has the shortest sequence and is the one service identified by `apiKey` instead of `entryId`. Its example attaches no listener and performs no login, so the whole pattern is a getter, an `init` call and a `fetchUI()` call:

```kotlin
val service = ZoomCCInterface.getZoomCCScheduledCallbackService()
service.init(
    ZoomCCItem(
        apiKey = callbackApiKey,
        sdkType = ZoomCCIInterfaceType.SCHEDULED_CALLBACK,
        serverType = CCServerType.CCServerWWW
    )
)
service.fetchUI()
```